`aws:PrincipalArn` and `aws:PrincipalOrgID` are the condition keys that identify who may assume the transcripts and review roles of a customer-held Amazon S3 bucket with Enterprise Frontier Safeguards (EFS) on Claude Platform. The caller must be in AWS account `804820989669`, and `aws:PrincipalOrgID` must equal Anthropic's AWS organization. An `ArnLike` test requires `anthropic-storage-broker-*` for the transcripts role and `anthropic-review-broker-*` for the review role. On both roles, an `ArnNotLike` test turns away roles under a path. The review role's version reads:

```yaml
ArnLike: {"aws:PrincipalArn": "arn:aws:iam::804820989669:role/anthropic-review-broker-*"}
ArnNotLike: {"aws:PrincipalArn": "arn:aws:iam::804820989669:role/*/*"}
```